**The demo returns a clean string, so why the comment about escaping?**

*In Anthropic's Python async tool loop example for the Claude Messages API, `run_tests` has a comment above its return line. The string looks harmless. What is the comment for?*

It's aimed at the code you'll write later. Here is the stand-in for the slow background tool:

```python
def run_tests(package: str) -> str:
    if stop.wait(timeout=10):
        raise RuntimeError("The test run was stopped.")
    # Real output is untrusted: escape its angle brackets.
    return f"{package}: 227 passed, 1 failed (test_login)"
```

That summary is fixed, but a real test suite's report is not. Whatever a real slow tool produces while your loop runs it in the background counts as untrusted. Escape its `<` and `>` characters before the text becomes the `content` of the `tool_result` that goes to Claude.